**Decision guide: choosing an integration route for a Zoom SDK app**

For teams building language wrappers or GUI applications on the Zoom Meeting and Video SDKs, the partner-built Zoom plugin in Anthropic's knowledge-work-plugins GitHub repository offers the use-case guide "SDK Wrappers and GUI Integration" (`skills/general/use-cases/sdk-wrappers-gui.md`). Its recommendations can be read as a series of questions.

**Is the app a headless bot or server-side program on Linux?** The guide pairs this case with direct C++.

**Is it a Qt or GTK desktop app on Linux?** The listed route is native C++.

**Is it a WPF, WinForms or other .NET app on Windows?** Build a C++/CLI wrapper and expose it to C#.

**On Windows, would P/Invoke do instead?** The guide prefers C++/CLI for four reasons. Complex C++ objects are difficult with P/Invoke but natively supported in C++/CLI. Callbacks and delegates need manual marshaling under P/Invoke, whereas C++/CLI bridges them automatically. Object lifetime requires manual GC (garbage collector) pinning with P/Invoke and is handled automatically with C++/CLI. Finally, `std::function` patterns are not supported through P/Invoke, but they work in C++/CLI with `std::bind`.

**Having chosen C++/CLI, what does the project need?** Three properties in the wrapper's `.vcxproj` file:

```xml
<ConfigurationType>DynamicLibrary</ConfigurationType>
<CLRSupport>true</CLRSupport>
<CharacterSet>Unicode</CharacterSet>
```

The first sets the output to a dynamic library, the second turns on C++/CLI, and the third selects the Unicode character set.